Interleaved thinking on Claude Platform increases the number of points in a tool-using turn where Claude can reason. Without it, Claude thinks once, at the start of its turn. With it, Claude can think again after each tool result. In a turn with two lookups, for instance, Claude could reason before the first call, again after the first result, and once more after the second result before answering.